Missing dependencies can make scvi fail to import, and `pip install scvi-tools[all]` resolves that. An incompatibility between PyTorch and CUDA shows up as `Version mismatch` and needs PyTorch reinstalled for the correct CUDA version. With CUDA not installed, the symptom is `No GPU detected` and the remedy is a CUDA toolkit that matches PyTorch. Exhausted GPU memory produces `CUDA out of memory`, eased by a lower batch_size or a smaller model. Anthropic's Bio-Research plugin collects these fixes in `environment_setup.md`, its scvi-tools environment reference.